`https://api.zoom.us/v2/users` is the Zoom REST API endpoint that the Zoom plugin's `build-zoom-rest-api-app` skill uses to demonstrate listing users with pagination. The example is a GET request with two query parameters, `page_size=300` and `status=active`, and it authenticates with a bearer access token in the `Authorization` header:

```bash
curl "https://api.zoom.us/v2/users?page_size=300&status=active" \
  -H "Authorization: Bearer ACCESS_TOKEN"
```